Claude Opus 5.5, Claude Sonnet 5.5 and Claude Fable 5.1 reject forced `tool_choice`, meaning `{"type": "tool"}` or `{"type": "any"}`, with a 400 error. Three alternatives exist for these models in the Claude API. The first is to set `tool_choice: {"type": "auto"}`, which lets Claude decide whether to call a tool, and to add an explicit instruction that names the tool. The second is to add `"strict": true` to the tool definition. The third is to use structured outputs through `output_config.format`.